**Is there a backup on Anthropic's side?**

*Honest newbie question. We encrypt a Claude Platform on AWS workspace with our own KMS key. If that key ever got deleted, surely Anthropic support could restore everything from its own copy?*

No. With customer-managed encryption keys (CMEK), the key lives in AWS KMS in the AWS account that hosts your organization. If it's deleted, Anthropic can't recover the data that the key protects.

Attaching a fresh key isn't a way out either. On Claude Platform on AWS, an attached key can't be removed from its workspace or replaced by another one. Once you attach a key, keep it in existence for as long as you need the data it protects.